**I'm developing a plugin in a local marketplace folder with accept edits mode on. Why is Claude Code asking me to approve edits to the plugin's files?**

Since Claude Code 2.1.339, dated December 7, 2026, edits to a plugin that was loaded from a local marketplace folder ask for your approval first. The release applied this to two permission modes: default mode and accept edits mode. Switching to accept edits therefore doesn't skip the prompt for these files. What triggers it is the target of the edit, a plugin loaded from a local marketplace folder, so expect the approval request when Claude changes the plugin you're working on in either of those modes.